**Planning note: moving a Claude Managed Agents prototype to Amazon Bedrock**

A prototype built on the Claude API can come to depend on tools that a second platform lacks. Claude Managed Agents tools are in beta on the Claude API, Amazon Bedrock and Claude Platform on AWS, with the beta header `managed-agents-2026-04-01`, but the tool lineup differs on Bedrock.

Start by counting what the prototype has. One entry of type `agent_toolset_20260401` in the agent's `tools` brings in the built-in toolset, and every tool in it is on unless the configuration says otherwise. That makes eight: `bash`, `read`, `write`, `edit`, `glob`, `grep`, `web_fetch` and `web_search`.

The last two are the gap. Amazon Bedrock offers neither the web fetch tool nor the web search tool. For searching the web there, an agent can use AWS's Web Search Tool through Amazon Bedrock AgentCore Gateway.

To learn how much the prototype relies on the web tools, create a variant on the Claude API with both switched off. A tool is disabled by giving it an entry in the toolset's `configs` array with `enabled` set to false. In the Python SDK:

```python
agent = client.beta.agents.create(
    name="Coding Assistant",
    model="claude-opus-5-6",
    tools=[
        {
            "type": "agent_toolset_20260401",
            "configs": [
                {"name": "web_fetch", "enabled": False},
                {"name": "web_search", "enabled": False},
            ],
        },
    ],
)
```

This agent keeps the six shell, file and search tools, which need no entries of their own. Tasks that it can no longer finish are the ones to redesign before the move.